Claude for Foundation Models carries a beta label on the Claude API. The Swift package, which lets apps on Apple platforms drive Claude with the Foundation Models framework, targets the server-side language model API that Apple introduced in the OS 27 betas. The practical warning attached to that label is that APIs might change during the beta, so code written against the package now may need revisiting before the beta ends.